`/law-student:cold-call-prep`, `/law-student:flashcards` and `/law-student:bar-prep-questions` are listed among the capabilities of the law-student plugin in Anthropic's claude-for-legal repository. Cold-call prep predicts the professor's questions for tomorrow's class and drills them. The flashcards skill works by subject with Leitner buckets, generating cards, drilling them, and promoting or demoting them across sessions. The bar prep skill supplies MBE or essay questions drawn from the student's weak-subject list.